**Q: I've handled conflict-of-interest reviews for years, and the slow part is chasing people for missing details. My understanding is that Anthropic has Claude do that chasing now. Correct?**

Correct. In Anthropic's outside business activity review, which covers employees who want to consult or join a nonprofit board, reviewers used to follow up with employees over multiple rounds to surface details. Now Claude reads the Outside Business Activity Request Form, asks for more information if it is needed, and proposes an outcome. Anthropic says the recommendation lands in the legal team's queue with the analysis already completed, ready for lawyers to approve.